What the apps call a scheduled task is also known as a Claude Code routine, and a routine can carry tags. When a tag key on a routine gets a value set, changed or removed, the event appears in the Compliance API activity feed (`GET /v1/compliance/activities`) with the routine's ID in `scheduled_task_id`. The type of that activity is `ccr_routine_tags_updated`, as in this excerpt:

```json
{
  "type": "ccr_routine_tags_updated",
  "scheduled_task_id": "trig_01HX..."
}
```